The first line of a prompt to Claude is the most important part of the entire request, according to Anthropic's "Building with the Claude API" course on Claude Academy. That opening line sets the stage for everything that comes after it in the prompt. The course teaches that getting it right can dramatically improve the results a developer receives from Claude.